**Q: Someone in a standup mentioned a "metaprompt" for Claude. What is it, and where does it live?**

It is a recipe in the Claude Cookbook that generates a prompt for you, meant for developers who don't yet have a first draft. Anthropic provides it as a prompt generator notebook, `misc/metaprompt.ipynb` in the `anthropics/claude-cookbooks` GitHub repository, and you can open it in Google Colab:

```
https://colab.research.google.com/github/anthropics/claude-cookbooks/blob/main/misc/metaprompt.ipynb
```

A first draft prompt is one of the three things that Anthropic's prompt engineering guidance expects you to have, along with clear success criteria and ways to test against them empirically. The notebook supplies that draft, which you then improve through prompt engineering.